Only actual figures, as the alternative-investments platform reported them, belong in the brief that Claude writes for an advisor reviewing a client's private investments. Estimating a fund's future net asset value (NAV), projecting its internal rate of return (IRR), or taking any other forward-looking step is ruled out. This restriction appears under the heading "No NAV/IRR forecasting or projections" among the out-of-scope items of the alts-brief skill, part of Anthropic's Claude for Financial Advisors plugin for Claude Cowork.